**Fetching a wider pool of precedents, then narrowing it**

Precedent search in the Claude Cookbook's MongoDB Atlas fraud review agent for Claude Managed Agents can pull extra candidates and let a reranker choose among them. With the default fanout of 5 and `k` of 5, the pool grows to 25:

```python
def rerank_pool_size(k: int, fanout: int, *, enable_rerank: bool) -> int:
    return k * fanout if enable_rerank else k
```

A supplied reranker scores them, and the best `k` by `relevance_score` survive, one per `transaction_id`. Without a reranker, or with the feature off, the first `k` candidates are used. The Python switch is off by default: `enable_rerank=False` on `tool_hybrid_search_similar_frauds`.